Databricks is a unified AI control plane for observability and evaluation, and Arize AI is a unified observability and evaluation platform for AI. The two are Anthropic partners for OpenTelemetry tracing, which means that traces from the Claude API and the Anthropic SDK can be sent to them. A trace holds the full record of one request, and these partners take it in because they accept the OpenTelemetry Protocol (OTLP).